**Q: Claude used to ask before it searched the web through our company's own search provider. Now it just searches in Cowork and Chat. How do I get the prompt back?**

Set `WebSearch` to `ask` in `builtinToolPolicy`. The behavior that you noticed came with Claude Desktop v19.9903.0 (2026-12-10): in third-party (3P) deployments, web search through an organization's own search provider began running without asking in Cowork and Chat. The `ask` value keeps the question. Make sure that you edit the right key, because the names are similar. For `WebSearch`, the key is `builtinToolPolicy`, while `toolPolicy` is the key used for connector tools such as those of the built-in Microsoft 365 connector.